During hour-long sessions, a home-renovation cost assistant on Claude Sonnet 5.5 has its conversation edited along the way. The developer notices that continuing an interrupted answer applies exactly the same edits as before, with nothing new, and files it as a bug.

It is the rule for combining context editing with Resumable Messages on the Claude API. Resumable Messages is a beta feature (header `resumption-2026-10-08`) that lets a paused turn continue from a token. A request that sends an `available` token repeats the context edits made earlier:

```json
"resumption": { "type": "enabled", "token": "Er0BCkYIBxgC..." }
```

Such a request makes new edits only after a server tool result. A server tool is one whose calls the API runs. If the assistant's resumed turn has no server tool result, the developer should expect the earlier edits again and no additional ones.